When Claude stops replying and a message asks the member to update Claude Science, the installed copy has dropped below the oldest version Anthropic supports. Replies stay blocked until the member updates. This required-update behavior of the Claude Science desktop app comes from a minimum supported version, chosen by Anthropic and not configurable by an organization's admins. The standalone app is closed, and its access ended December 16, 2026, with Enterprise access lasting to January 8, 2027.